Claude Code, as Anthropic's "Claude Code: Foundations" webinar describes it, is "the agentic coding tool that lives in your terminal and your repo." The description places the tool in two locations: the user's terminal, where its CLI is installed, and the user's code repository, which the tool is pointed at when it is given a task.